HTTP status 403 from a Claude API token count (`POST /v1/messages/count_tokens`) is the status paired with the error code `organization_media_urls_disabled`, read from `error.details.error_code` in the response body. The similar-looking `organization_url_fetch_disabled` does not share that status and comes with a 400. Two more codes that use 400 on this endpoint are `claude_code_key_creator_not_member` and `organization_on_hold`.